**A 400 with no `error_code` from External Storage activation**

The Claude Admin API's activate request, which asks Anthropic to check a Google Cloud Storage bucket for customer-owned storage in Enterprise Frontier Safeguards (beta), can return a 400 error that lacks `error.details.error_code`. Anthropic responds this way when it refuses the bucket's region, project number, or bucket name. Read the error's `message`, which states what to do. The request acts on an External Storage, Anthropic's record of your bucket.